A study nurse reviewing a draft asks how the assessment chapter will know about the visit schedule and patient population that were written earlier.

The clinical-trial-protocol skill in Anthropic's life-sciences repository handles this with required reading. Before writing Sections 8-11, the operational, assessment and statistical part of the protocol, Step 4 has Claude read three things. The first is the protocol template, with a focus on Sections 8-11. The second is `waypoints/02_protocol_foundation.md`, which holds Sections 1-5. The third is `waypoints/03_protocol_intervention.md`, which holds Sections 6-7.

The two earlier protocol files are read to understand the existing context, especially the study design, endpoints, population and Schedule of Activities. The template's location comes from the `protocol_template` field in `waypoints/intervention_metadata.json`.